A developer signed in to a console-managed organization can still get Claude Code sessions that default to `bypassPermissions`, if the computer's managed settings chose that mode. From Claude Code 2.1.337, the default permission mode persists beside the Enterprise Admin Console, as do `agent` and `skillOverrides`. Hooks, plugins, managed MCP servers, required versions, model names, cloud credentials, and proxy variables in `env` also stay in force. To make Claude Code refuse that mode, an admin turns on the console field **Disable bypass permissions mode**.